In the pod for a ferry operator's schedule assistant, three containers run side by side: the app, a log shipper and a metrics exporter. The app fetches its own identity token, and the developer is about to mount the host's agent directory into all three for symmetry.

The application container is the one that needs the mount. With Workload Identity Federation and Idira Secure Workload Access (SWA), a token provider function asks the SWA Agent for a JWT-SVID, the short-lived token that the Anthropic SDK exchanges for an access token. In Kubernetes, use a `hostPath` volume to mount `/tmp/swa-agent/public` at the same path in the application container, then set `SPIFFE_ENDPOINT_SOCKET` to `unix:///tmp/swa-agent/public/api.sock`.

Leave the other two containers without it. Any process that can fetch the workload's JWT-SVID can call the Claude API as the workload, so access to the socket should be limited.